**Porting a geography setting from the Messages API to a managed agent**

Developers moving from the Messages API to Claude Managed Agents need to relocate their inference geography setting. A Messages request carries it at the top level, but an agent definition holds it one level down, beside the model's `id`. Agent fields such as `name`, `system` and `tools` are top-level, whereas `inference_geo` goes within `model`:

```json
{
  "name": "Ported agent",
  "model": {"id": "claude-opus-5-6", "inference_geo": "global"}
}
```